`error.details.error_code` is the field in a Claude API error response body that holds the endpoint-specific error code for List Effective Spend Limits (`GET /v1/organizations/spend_limits/effective`). For this endpoint, which serves Claude Enterprise organizations and not Claude Console organizations, the one endpoint-specific value is `organization_type_not_supported`, which accompanies HTTP status 400. The path is nested: `error`, then `details`, then `error_code`.